**Briefing: the CoCounsel Legal plugin for Claude**

CoCounsel Legal is a plugin listed in the Claude marketplace on claude.com, at https://claude.com/marketplace/plugins/cocounsel-legal. The page carries an "Add to Claude" link for adding the plugin to Claude.

*What the plugin delivers.* The listing states its purpose in one sentence: "CoCounsel Legal delivers comprehensive Westlaw Deep Research reports with inline, linked citations to Westlaw and Practical Law sources." Three points follow from that claim. The output is a report, specifically a Westlaw Deep Research report. Its citations are inline and linked, meaning that they sit within the text of the report and work as links. The cited material comes from two named places, Westlaw and Practical Law.

*What the plugin contains.* Under the heading "What's included," the listing shows one skill, named `cocounsel-legal:deep-research`. The skill comes with a description that tells Claude when to use it.

*When the skill applies.* According to that description, Claude should use `cocounsel-legal:deep-research` whenever a user specifically requests legal research, specifically requests Westlaw Deep Research, or asks for CoCounsel Legal support. The description gives the product name in two forms, "CoCounsel Legal" and "cocounsel legal." It goes on to name a further case involving certain kinds of questions, but the marketplace page cuts the wording off partway through.